The `ApiKey` property of `AnthropicClient`, in the Anthropic C# SDK, takes a Developer API key that serves as the client's credential for the Claude API. It has no default value. The client can read the key from the `ANTHROPIC_API_KEY` environment variable, or the program can assign it manually when constructing the client:

```csharp
using Anthropic;

AnthropicClient client = new() { ApiKey = "my-anthropic-api-key" };
```